A book-swap shelf app for office lobbies needs several `Book` records from Claude at once. Its Java developer holds them in a variable inside a method, `List<Book> results`, and tries to use that type to describe the expected reply.

That can't produce a valid JSON schema for structured outputs in the Claude Java SDK. The reason is generic type erasure: Java preserves generic type information for fields in a class's metadata, but erases it in other scopes, local variables included. The fix is to put the list in a field of a wrapper class:

```java
static class Book {
    public String title;
}

static class BookList {
    public List<Book> books;
}
```

Because `books` is a field, its `List<Book>` type survives, and the SDK can derive a schema from it. The developer passes `BookList.class` to `outputConfig(Class<T>)` on the request builder.